Priya is writing a small server that exposes her team's inventory data to AI applications, and she has sketched six kinds of exchange: quick lookups, slow reports, follow-up questions and several update feeds. She wonders whether each one needs its own wire design.

The Model Context Protocol (MCP) specification, revision 2026-07-28, defines the message patterns of the core protocol, meaning the ways a client and server compose JSON-RPC requests, responses and notifications into interactions. There are three:

- **Request and Response:** the client asks, and the server returns a result or an error.
- **Multi Round-Trip Requests:** the server needs client input first, so the client retries the request with that input.
- **Subscribe and Notify:** the client opens a long-lived stream of change notifications.

Priya sorts her sketches accordingly: lookups and reports use the first, follow-up questions the second, update feeds the third.